**Q: I assumed the console on a self-hosted Managed Agents server was something I had to opt into. Which switch controls it, and can I turn it off?**

It is on unless you disable it. On a self-hosted Claude Managed Agents server, the `console.serve` setting controls whether the server serves the console on your server, and its default is `true`. The matching environment variable is `CMA_CONSOLE__SERVE`.

To stop serving the console, set it to `false` in the settings file:

```yaml
console:
  serve: false
```

With Docker Compose, that file is `compose.config.yaml`, beside `docker-compose.yml`. On Kubernetes, it is the `server.config` value of the server Helm chart. Restart the servers afterward and check that they started.